**Choosing the first focused control in a Claude Code mod's pane**

When a pane drawn by a Claude Code mod opens, the author may want one particular control, such as a text field, to start with the focus. Adding `autoFocus: true` to that control's props in the mod's JavaScript does this:

```javascript
Input({ key: 'new-note', autoFocus: true, onSubmit: async (value) => { notes = [...notes, value] } })
```

The remaining controls should not carry the prop at all, because it takes no value besides `true`. The VS Code extension disregards it and draws the control as though the prop were absent.